A newsroom's sync script sets every undeclared Claude setting to null so that Slack channels match the repository. On the sports desk channel the request returns `400`, and the new instructions in the same request never appear.

The channel stores a reply mode, the Claude Tag setting for how Claude takes part in a channel. The Claude Tag API (beta, Claude Enterprise organizations only) doesn't allow clearing it: a request that clears a stored reply mode returns `400`. When the API rejects one setting for a channel or workspace, it stores none of them, which explains the lost instructions.

The fix is an exception in the clearing logic. Send the reply mode only when the configuration declares one, and otherwise leave it out of the request entirely. A setting that's left out keeps its value, so the sports desk retains its current reply mode.